**Q: Auto-update downloaded a newer version of a plugin, but my Claude Code session behaves like the old one. Do I have to quit?**

Usually not. Auto-update in Claude Code writes the new plugin versions to disk, and the running session keeps the set of plugins it loaded earlier. To bring the fetched versions into the session you have open, run:

```
/reload-plugins
```

If you skip that, the new versions load by the next time you start Claude Code. One exception matters for plugins that ship monitors: when a copied plugin updates mid-session, its monitors move to the new version's path only after a session restart.